# Questions about unsandboxed commands in Claude Code

**Does turning on Bash sandboxing put every shell command in the sandbox?**
No. Sandboxing has the operating system limit the writes and network hosts of Claude's shell commands, but some commands can run without it. Examples are commands you exclude, commands Claude retries outside the sandbox, commands you type after `!` at the Claude Code prompt, and commands Claude runs when sandboxing fails to start.

**Will I be asked before Claude runs a command unsandboxed?**
That depends on the permission mode. Manual and `acceptEdits` ask you when an unsandboxed command needs approval. `dontAsk` denies the command. In `bypassPermissions`, the command can run with no permission prompt, apart from actions no mode auto-approves.

**Why did an unsandboxed command run in Manual mode with no prompt?**
Some unsandboxed commands can skip approval. An unsandboxed retry or an excluded command can skip it by matching an allow rule such as `Bash(curl *)`. Read-only excluded commands can skip it too.

**Does `acceptEdits` add an exception?**
Yes. In that mode, excluded filesystem commands such as `mkdir` and `touch` can run without approval.

**How do the same modes treat a host I haven't allowed?**
Manual and `acceptEdits` ask you, and `dontAsk` blocks the host. Under `bypassPermissions`, the command can connect with no network prompt.

**Does `plan` mode always ask about such a host?**
Not always. A command in `plan` mode can connect to a host you haven't allowed if `bypassPermissions` mode is available. When that mode is unavailable, you're asked.